**How is the Extended column worked out, and what shows there when a supplier gave only a lot price?**

In the bid comparison produced by Claude for Manufacturing's `supplier-quote-request` skill, Extended is the unit price multiplied by the break quantity (the order quantity that table covers), and it is computed in code. A bid with no unit price at that break reads "not quoted per unit", with its `as_quoted` value, the supplier's own wording, beside it. Where a lot price is shown divided, it is labelled "derived from a lot price, not quoted" and is not ranked. A quote like the skill's example "$410 for 200" therefore never competes in the ranking as a per-unit price.